"Upgrading from research preview" is the guidance to read first if you already have a research preview MCP tunnel in claude.ai and plan to replace its certificate authority (CA) with the Claude Enterprise procedures. You can recognize such a tunnel from its page, which shows a **Beta** badge or **Beta token**, or has no **Connect tokens** section.